Rust is one of the languages with a client SDK for the Claude API, and its SDK carries a beta label. The remaining client SDK languages are Python, TypeScript, C#, Go, Java, PHP, and Ruby. Among the eight, Rust is the one marked as beta. An overview of the client SDKs is available at `https://platform.claude.com/docs/en/cli-sdks-libraries/overview`.